**Q: Quick curl to list RBAC roles? And is the version header mandatory?**

This calls the Claude API's List RBAC Roles endpoint, `GET /v1/organizations/rbac_roles`:

```bash
curl https://api.anthropic.com/v1/organizations/rbac_roles \
    -H 'anthropic-version: 2026-10-21' \
    -H "Authorization: Bearer $ANTHROPIC_API_KEY"
```

The `anthropic-version` header is optional on this endpoint; the command above sets it to `2026-10-21`. The key in the `ANTHROPIC_API_KEY` environment variable goes in the `Authorization` header as a bearer token. With no query parameters, you get the default page size of 20 roles. The call works for Claude Enterprise organizations only, because the RBAC Roles API is limited to them.